**Q: I copied the curl command for fetching a review item and swapped in the Google Cloud address. I figured `$ANTHROPIC_API_KEY` stays in the Authorization header. Does it?**

The header stays, but the Google Cloud (Anthropic managed) example puts a different token in it. For Get Review Item in the Claude API's beta Compliance API, it authenticates with a Google application-default access token, printed by `gcloud`:

```bash
curl https://claude.googleapis.com/v1/projects/$ANTHROPIC_GOOGLE_CLOUD_PROJECT/locations/global/claudeOrganization/invoke/v1/compliance/review/items/$ITEM_ID \
    -H 'anthropic-version: 2026-10-21' \
    -H "Authorization: Bearer $(gcloud auth application-default print-access-token)"
```

The shell runs `gcloud auth application-default print-access-token` and inserts its output after `Bearer`. `$ANTHROPIC_API_KEY` belongs to the example for the direct Anthropic API at `https://api.anthropic.com`.